Code Review is a plugin listed in the Claude marketplace on claude.com. It automates code review for pull requests by running multiple specialized agents that work in parallel on the same set of changes. The issues that the agents find are scored by confidence. The listing summarizes the plugin as "Automated code review for pull requests using multiple specialized agents with confidence-based scoring".